**The Vertex OAuth field names in older Claude Desktop versions**

**Vertex OAuth** was the prefix of the OAuth field names in the **Vertex AI credentials** card of Claude Desktop on 3P before version 19.28495.1. Those fields hold the client ID, client secret and scopes for in-app Google sign-in to Google Cloud's Agent Platform (formerly Vertex AI). From Claude Desktop 19.28495.1 on, their names start with **Google OAuth**, as in **Google OAuth client ID**.